**When Anthropic ships a new Claude model, JPMorganChase staff have to wait for an internal sign-off first, right?**

Yes. New Claude models go through JPMorganChase's own approval process before anyone at the firm can use them. Access to Claude at the firm also widens in stages. Anthropic described both practices in its November 9, 2026 article on how JPMorganChase runs Claude Code as a regulated firm.